**Setting Up and Governing Claude Cowork: An Overview**

Bringing Claude Cowork into an organization is the job of a rollout team, the group responsible for getting it configured, putting governance in place, and launching it to staff. Claude Academy serves this group with a page titled "Set up and govern Cowork," which collects the material the team needs for setup, governance, and rollout.

Planning starts with the setup checklist. The checklist exists to get the fundamentals in place so that people can begin using Cowork. As items are completed, progress is saved in the browser where the work is being done.

Training is the next area, and Claude Academy divides it into four activities:

1. Establishing a champion program
2. Designing an enablement program
3. Sharing Anthropic courses
4. Exploring AI Fluency behaviors

The fourth activity gives the rollout team a target for coaching. AI Fluency is a framework of four behaviors known as the 4 Ds: Delegation, Description, Discernment, and Diligence. Together they show what fluent use of Cowork looks like. A coach who knows the 4 Ds has a defined picture of skilled use to steer colleagues toward.

**Review questions**

*Where does a rollout team find its setup and governance materials for Cowork?* On Claude Academy, under "Set up and govern Cowork."

*Where is progress on the Cowork setup checklist kept?* In the browser being used.

*Which framework includes Discernment and Diligence?* AI Fluency, whose other two behaviors are Delegation and Description.